**Cleaning up a tool definition while chats are still open**

A travel booking assistant keeps conversations open for days while customers decide. Its team needs to strip nonstandard keywords from a strict tool's schema, because Claude Sonnet 5.6 rejects most of them with a 400 error. They plan to ship the cleaned schema to every chat at once.

Open chats need care. On Claude Sonnet 5.6, changing a tool's schema in a running conversation counts as an edit to earlier turns, and such edits return errors by default. If the change can't be avoided, send the `thinking-binding-controls-2026-08-01` beta header and this setting until the conversation ends:

```json
{
  "thinking": {
    "type": "adaptive",
    "block_binding": { "prefix_mismatch_behavior": "drop_block" }
  }
}
```

The Messages API then drops the failing thinking blocks and lists them in the response's top-level `input_transformations` array. This setting is a stopgap, because dropping blocks can raise output tokens.